**Pre-launch checklist: moving an app to a Claude model with preserved thinking**

Requests that return thinking blocks to these models get a prefix check, which verifies that the content ahead of each block has not changed. Work through the list before switching.

- [ ] **Is the target model covered?** The prefix check is stable on `claude-opus-5-6`, `claude-opus-5-5`, `claude-sonnet-5-6`, `claude-sonnet-5-5`, `claude-haiku-5-5`, `claude-fable-5-2`, `claude-fable-5-1`, `claude-mythos-5-2` and `claude-mythos-5-1`. An app that calls no model with preserved thinking has nothing to change.
- [ ] **Where will it run?** The feature is listed as stable on the Claude API, Claude Platform on AWS, Amazon Bedrock (bedrock-runtime included), Microsoft Foundry, and Claude Models on Google Cloud in both the Anthropic managed and Google managed forms.
- [ ] **Does an Anthropic product keep the history?** If Claude Managed Agents, Claude Code or claude.ai manages it, you can stop here.
- [ ] **Is your own code append-only?** That means returning assistant turns exactly as received (empty thinking blocks too), sending one fixed copy of `system` and `tools` per conversation, and adding each update as a new final message that stays in place. Such code needs no changes, provided nothing rewrites its requests on the way.
- [ ] **Do you use the MCP connector?** Then the append-only habits are not sufficient alone. Pin each server's tool list as well.
- [ ] **Do you shorten long conversations?** Trimming, collapsing or summarizing older turns while leaving the latest ones unchanged alters what precedes the kept thinking. Choose one of two fixes: let the API write the summary, or remove the thinking from the turns you keep.